# Building a session monitor that handles advisor threads (Claude Managed Agents)

Suppose you are writing a dashboard that lists every thread in a Claude Managed Agents session (beta, header `managed-agents-2026-04-01`). If the agent has an advisor, a model that the primary thread consults mid-turn for guidance, the dashboard has to treat its threads as their own category.

**Step 1: Read advisor activity from the thread list.** Each consultation runs as its own thread, and these threads show up in the session's thread list. You can recognize one by its `agent` value, which takes the form `{"type": "advisor", "model": ...}` and carries the model you configured. Its `parent_thread_id` points to the primary thread.

**Step 2: Keep it out of the subagent panel.** An advisor is not a subagent. It is absent from the results of the agent's `list_agents` tool, and `send_to_agent`, the tool for sending a subagent a follow-up message, cannot reach it. Subagents cannot consult it either; that ability belongs to the primary thread alone.

**Step 3: Exclude it from the capacity gauge.** If you show progress toward the 25-child-thread limit, skip advisor threads, because they are exempt.

**Step 4: Avoid double counting tokens.** Consultation tokens are reported in the advisor thread's usage and also in the session's usage totals. They are billed at the advisor model's rates, and they draw down a session budget at that model's list price. The dashboard needs no caching toggle, because prompt caching on the advisor's side happens automatically.

**Step 5: Expect transcripts to remain.** Sessions are stateful resources, and their transcripts stay until you delete them. The feature is not eligible for zero data retention (ZDR), apart from self-hosted Managed Agents under Legacy ZDR, and it is not eligible for HIPAA.

Advisor models are unavailable on Amazon Bedrock.